**Q: Am I right that fetching one participant's QoS from the Zoom dashboard and listing QoS for many participants use different scopes?**

You are. QoS (quality of service) calls in Zoom's Dashboards API are split this way in the granular OAuth scopes reference of the partner-built Zoom plugin, found in Anthropic's knowledge-work-plugins repository. Getting a single participant's QoS uses `dashboard:read:meeting_participant_qos` for a meeting and `dashboard:read:webinar_participant_qos` for a webinar. Listing participants' QoS uses `dashboard:read:list_meeting_participants_qos` for a meeting and `dashboard:read:list_webinar_participants_qos` for a webinar. The list scopes add a `list_` prefix and use the plural `participants`. Each of the four ends in `:admin` or `:master`, for example `dashboard:read:meeting_participant_qos:admin`.